# Troubleshooting a Claude Enterprise MCP tunnel after adding a route

A route maps a name to an internal MCP server in your tunnel stack. These entries cover what to check after adding one.

**The tunnel client can't connect, and no route works.** Count the routes. The client fails to connect with more than 100, and the failure takes down all of its routes.

**Older servers became unreachable after an IP range was added.** By default the proxy allows the RFC 1918 private ranges. Setting `upstream.allowed_ips` replaces that default and does not extend it. The list must hold the ranges of your other servers along with the narrowest range that covers the new address.

**Older servers became unreachable after an egress entry was added.** This applies to the Helm chart with its egress policy on. While the top-level `networkPolicy.egress.mcpServers` list is empty, a default rule allows all pods in the release's namespace. The first entry ends that rule, so the other servers need entries too.

**The new hostname isn't on the proxy's server certificate.** Wildcard certificates, such as the setup component's, cover a new route with no action. With a certificate of another kind, renew it with one that includes the new hostname.

**On Docker Compose, the route is only half defined.** The entry under `routes` in `config/mcp-proxy.yaml` needs a partner under `servers` in `config/tunnel-client.yaml`, such as `- name: docs`. Deployments through Helm, Argo CD, or `kubectl apply` define the route in `gateway.config.routes`.

**OAuth sign-in fails.** If the authorization server has a tunnel route and split metadata, confirm that the MCP server's `/.well-known/oauth-protected-resource` lists that route's hostname in `authorization_servers`.